# Manual versus information-only controls in Security posture

Two kinds of control on the claude.ai Security posture page get no result from an automatic check, and they are easy to confuse. The reasons differ, and so do the results that the Compliance API reports for them.

The third kind makes a useful baseline. An automatic control such as `sso_enabled` is checked by comparing `current_value` with `desired_state`, the recommended value, and the check decides the result unless an attestation (a person's recorded statement on the control) is in effect.

| | Manual control | Information-only control |
| --- | --- | --- |
| Example | `oauth_conditional_access` | `allowed_invite_domains` |
| What is missing | Anthropic's ability to read the setting | A recommended value |
| What decides the result | A person | Nothing |
| Result with no attestation in effect | `not_attested` | `descriptive` |
| Rated once attested? | Yes | No |

A manual control covers a setting outside Anthropic's view, for instance one kept in another vendor's console. A person supplies the verdict, and until an attestation is in effect the control shows Not attested.

An information-only control has nothing to be measured against. Without a recommended value there is no comparison to pass or fail, so Security posture reports the control and leaves it unrated.

Seeing `descriptive` does not prove that a control is information-only. The same result covers controls that do not apply and controls that could not be read. In all of these cases the control remains unrated even if someone attests to it. For a work queue, `not_attested` points to a statement that a person can supply, whereas attesting a `descriptive` control changes no rating.